Claude Fable 5.1 and Claude Fable 5.2 both cost least on the 1-hour prompt cache when Anthropic inserted 45-minute pauses into a 5-issue triage session. Mean USD per session:

| Model | 1-hour | Keep-alive | Plain 5-minute |
| --- | --- | --- | --- |
| Claude Fable 5.1 | $0.59 | $0.71 | $1.68 |
| Claude Fable 5.2 | $0.53 | $0.65 | $1.43 |

Keep-alive is the 5-minute cache refreshed by `max_tokens: 0` requests every 4 minutes. Sessions that lost such requests are excluded from the keep-alive means.